PR Steward, an agent for open GitHub pull requests, has certain requests refused by Anthropic's service when its session runs in an Anthropic-hosted environment and acts as its GitHub App. The service refuses:

- Approving a pull request
- Changing branch protection, rulesets, or statuses
- Writing check runs
- Deleting a branch
- Pushing tags